**Q: Fastest way to waste an ad budget, per the ad-manager skill?**

A mismatch between the ad and its landing page, the page people reach after clicking. The ad copy reference in the ad-manager skill, part of Anthropic's Small Business plugin, has a rule that reads "Match the ad to the landing page." Its example is an ad promising USD 89 that sends people to a page showing no price at all, which the reference calls "the fastest way to waste a budget." Under this rule, a specific price stated in the ad should also appear on the page the ad links to.